**Q: Only the process that displayed the approval prompt can approve a tool call in Claude Managed Agents, correct?**

Not with the Python reference custom tool loop (the `async` client pattern for the beta sessions API). It treats the first processed `user.tool_confirmation` event for a call as the decision, whoever sent it. A second client can approve the call, and so can an earlier run of the same process. An allow also ends an approval prompt that is still open. A confirmation that is only queued doesn't count yet, since the server can still drop it.

The sender isn't checked, and that carries a risk. A script able to use an API key, a Claude API access token or a self-hosted worker's cloud credentials can approve its own call, so keep those credentials out of its reach.